Mei, a student working on a class project, opens the list of earlier prompts in Claude Code with `/rewind`. One entry puzzles her. Her prompt only said to run the linter with auto-fix, and Claude edited nothing directly in that turn, yet file changes are listed beneath it.

The count is correct. Under each prompt, the Claude Code rewind menu tallies changes to files Claude had already edited with its file editing tools, no matter what made those changes. Two prompts earlier, Claude had edited `main.js`. The linter, a shell command, then modified that file, so the linter prompt lists file changes too.

Mei can select that prompt and choose **Restore code** to undo the linter's work on `main.js`. Files that only the shell command changed aren't tracked and stay as they are.